Refreshing on the server and caching with a buffer is the recommended way to manage Zoom access tokens for backend automation that has no user consent screen. The reason is that tokens of this app type, Server-to-Server OAuth, expire quickly. The recommendation comes from the Token + Scope Playbook, the troubleshooting file on invalid tokens and missing scopes in the rest-api skill of the partner-built Zoom plugin for Claude.